**How do dotted keys like `risk_detection.serve` map onto the settings file?**

*Do I paste the key in literally, dots included? This is self-hosted Claude Managed Agents on Docker Compose.*

No, each dot marks a level of nesting in the server's settings file:

```yaml
risk_detection:
  retention_age: 672h
console:
  timezone: UTC
```

If a section with that name already exists, add the key to it. Risk detection has three such settings: `risk_detection.serve`, `risk_detection.retention_age` and `console.timezone`. Their variables are `CMA_RISK_DETECTION__SERVE`, `CMA_RISK_DETECTION__RETENTION_AGE` and `CMA_CONSOLE__TIMEZONE`, but Docker Compose and Kubernetes need the values in the file, not in variables. On Kubernetes, they go under `config` in your existing `server` block. Apply the change after every edit. A retention value like the one above starts deleting old reviews, and that deletion is irreversible.